**Q: I ran my personal benchmark in Claude once and got a clean table. Why would I need to run it again?**

Because, as the Claude Academy course AI Fluency for Scientists (beta) points out, Claude doesn't give exactly the same answer twice. A single benchmark run is therefore like a single measurement, and it needs a replicate, a repeat under the same conditions. Lesson 38 of the course, "Run it twice," is a 3-minute exercise built on this idea. You run your benchmark two times with nothing changed and see how much the result varies. Any item that differs between the two tables is noise.